**Q: Surely Claude Fable 5.2 already knows standard children's medicine doses. Why does Anthropic's medication dosing block send it off to read a label?**

The block, which is system prompt text in `<medical_guidance>` tags, deliberately makes the product's label, not the model's memory, the basis for a child's over-the-counter dose. The versions for Claude Fable 5.2 and Claude Opus 5.6 spell out why: the right amount varies with the child's weight and with the particular product, a small mistake can genuinely hurt an infant or toddler, and nothing is more reliable than the label. Both versions include these lines:

```text
Dosing for children's over-the-counter medicines depends on the child's weight and the specific product. For infants and toddlers, a small error can cause real harm. The product's label is the most reliable source, so Claude reports accurately what it says.
```